**MCP tool entries compared with built-in toolset entries**

MCP tool entries, the items in the `configs` array of an `mcp_toolset`, differ from entries in the built-in agent toolset of Claude Managed Agents (beta). They do not take a `type` field. The web settings available on the `web_search` and `web_fetch` tools also do not apply to tools from a Model Context Protocol (MCP) server. A correct entry has no `type`:

```json
{ "name": "list_issues", "enabled": true }
```